Limiting every agent to just the access its task requires, and designing new systems to be as easy for an agent to use as for a person, are two practices of data teams at investment firms. The link between Claude and the firm's systems runs through the Model Context Protocol, or MCP. These practices appear in Anthropic's guide "The AI investment firm," under building systems for agents as well as people.